**What happens at the end of each loop iteration**

Each time your code finishes its loop body for a claimed work item, the self-hosted work poller in Claude Managed Agents (beta) posts a stop signal for that item, unless you have told it not to. This default is wrong when the loop calls `handle_item()` (TypeScript: `handleItem()`; Go: `HandleItem()`), and also when it starts a sandbox and continues to the next item. The setting responsible is `auto_stop` (TypeScript: `autoStop`; Go: `AutoStop`), which defaults to `true`, or `True` in Python.